Knitters upload a picture of a swatch to a Claude-based pattern tool and get a stitch-chart file back. To judge a test case, the developer opens the report, then hunts through two folders for the matching picture and chart.

The claude-api skill's eval report can show images, screenshots and generated files inline. Each one is saved as a sidecar file, a separate file kept alongside the eval output, and referenced through the structured `attachments` slot.

Where the slot goes depends on direction. Inputs, such as the swatch picture, are referenced on the case's row in `results.jsonl`, the file of per-case scores. Outputs, such as the generated chart, are referenced on the relevant turn of the case's trace, the transcript at `traces/<id>_rep<k>.json`, where `attachments` is an optional field beside `role` and `content`.